Permissions at a chain of veterinary clinics live in a YAML file, and the developer who maintains it wants a script that pushes each permission bundle into the clinics' Claude Enterprise (claude.ai) organization on every merge.

Those bundles correspond to custom roles, and the Admin API cannot write them. Custom roles are read-only through the API. They are defined in claude.ai organization settings (https://claude.ai/admin-settings) or provisioned by Anthropic. The endpoints under `/v1/organizations/rbac_roles` catalog the organization's own custom roles and the permissions each one grants.

The script can still run in the other direction. It can read the roles and their permissions with an Enterprise Admin API key, compare them with the YAML file, and report differences for someone to fix in organization settings. These endpoints exist only for Claude Enterprise organizations; Claude Console (Claude Platform) organizations do not have them.